Worker answers are marked OK or DEGENERATE without any extra sub-agent launch, because the judge that plans the following round reviews them as part of its job. A DEGENERATE mark is only recorded, and the query is not run again. The marks end up appended to the query lines of DIR/index.md in the run directory DIR, after the judge has written them to DIR/judge/screen_r{r}.md for round r. This arrangement is the Screen step of `/math-proof:siege`, a skill in the math-proof plugin for Claude Code.